**Writing the Introduction of a Phase 2 or 3 Protocol with the clinical-trial-protocol Skill's FDA Template**

The clinical-trial-protocol skill in Anthropic's anthropics/healthcare repository includes an asset named `FDA-Clinical-Protocol-Template.md`. It is a suggested format for Phase 2 and 3 trials funded by the National Institutes of Health (NIH) and conducted under an FDA Investigational New Drug (IND) or Investigational Device Exemption (IDE) application. Its Introduction moves from why a trial is needed, to what is already known, to what participants may gain or lose.

Section 2.1, Study Rationale, states the problem or question and the reason for conducting the trial. The template suggests describing the population, the disease, the current standard of care if one exists, and the limitations of knowledge or available therapy.

Section 2.2, Background, supplies the evidence. It summarizes nonclinical in vitro or in vivo findings that have potential clinical significance, along with relevant clinical research and any history of human use or exposure, including use in other countries and clinical pharmacology studies. It discusses important literature and data, with citations listed in Section 11, References. It also gives the clinical, epidemiological or public health context and explains the trial's importance and any treatment issues or controversies.

Section 2.3, Risk/Benefit Assessment, is a heading under which no text is entered. Its content goes into 2.3.1 Known Potential Risks, 2.3.2 Known Potential Benefits and 2.3.3 Assessment of Potential Risks and Benefits. For both risks and benefits, the primary evidence is the package insert or device labeling when one is available from a licensed or approved product, and the Investigator's Brochure (IB) when the product is investigational. Published literature can supplement these documents. When they cannot describe the risks or benefits, the discussion rests on published literature, referenced appropriately.